Picture a Claude Haiku 4.5 agent that patches code in some sessions and digs through web pages in others. One coding-tuned advisor prompt for both would be risky: on Anthropic's internal browse-comprehension benchmark, n = 1,266, a close variant of such a prompt cost about 4 percentage points of accuracy relative to the built-in default. The agent should stay on the standard suggested blocks, or switch only when an existing workload-type signal says coding. The prompt in question is the Haiku coding block for the advisor tool (beta).